# Dates that matter when planning around Claude Sonnet 5.6

Several dates are attached to a Claude model, and they answer different planning questions. In calendar order:

**June 2026.** This is the reliable knowledge cutoff of Claude Haiku 5.5 and Claude Fable 5.2. The term means the date through which a model's knowledge is most extensive and reliable.

**October 2026.** Both the training data cutoff and the reliable knowledge cutoff of Claude Sonnet 5.6 fall in this month. Claude Opus 5.6 has the same reliable knowledge cutoff.

**December 21, 2026.** Claude Sonnet 5.6 was released, with the status Active (latest).

**December 21, 2027.** Retirement of Claude Sonnet 5.6 will come no sooner than this day. It is an earliest possible date, one year after release, and not a scheduled shutdown.

The four-month gap between June and October matters when picking a model. Claude Haiku 5.5 beats Claude Sonnet 5.6 on cost and speed, with prices from $0.10 input and $0.50 output per million tokens (against $2 and $10) and a comparative latency of Fastest (against Fast). A feature that leans on the model's own knowledge of late summer 2026 falls inside the reliable range of Sonnet 5.6 and outside that of Haiku 5.5. Paying more does not close the gap either, since Claude Fable 5.2 at $8 and $40 shares the June cutoff.

A roadmap entry should also record which model ID each deployment uses. Five platforms accept `claude-sonnet-5-6`: the Claude API, Microsoft Foundry, Claude Platform on AWS, and both the Google managed and Anthropic managed forms of Claude Models on Google Cloud. Amazon Bedrock (bedrock-runtime) is the exception, with `global.anthropic.claude-sonnet-5-6`.